**Forcing Claude Code to sign in again**

When a member's apps, Claude Code among them, need to go through sign-in again, the OAuth tokens issued to that member for the organization have to be ended. Those tokens nearly always stop immediately, though one hour is the longest a token may keep working. A Claude Enterprise organization ends them with the Claude API's beta Sign Out User endpoint, `POST /v1/organizations/users/{user_id}/sign_out`. Only tokens issued for the organization making the request are covered.